`slack_workspace_id` is an optional String argument of the `anthropic_beta_claude_tag_slack_workspaces` data source in the Anthropic Terraform provider (public beta). It takes Slack's identifier for one workspace, the value found in the workspace object's `slack.workspace_id`, which starts with `T`. It does not take the workspace object's `id`. When the argument is given, the result holds that one workspace, or nothing if the workspace is not set up in Claude Tag.

```hcl
data "anthropic_beta_claude_tag_slack_workspaces" "one" {
  slack_workspace_id = "T0123ABCD"
}
```